Coordinated disclosure, like every other form of reporting, stays in the user's hands when an audit stumbles on a likely vulnerability. Claude's part is limited to raising the finding right away and handling its details as sensitive information. These three instructions apply during the Default Attack Surface Reduction stage, where vulnerabilities are a byproduct of gating unused code, in the attack-surface-analysis skill of the Claude Security plugin for Claude Code.